On Monday morning, Jamal's help desk hears from several staff that their saved Claude workflows are unavailable and that they can't build new ones. On Friday, the organization's Primary Owner had applied the HIPAA configuration to Claude Code (local mode) and Cowork (local mode).

The two events are connected. Applying that configuration turns off Skills, and it also turns off User-created skills, the setting that lets members make their own. Each stays off until an Owner switches it on in Organization settings > Plugins & skills, in the "Policy" tab. Jamal passes both requests to an Owner.

One ticket he can't resolve comes from a manager who wants to send a skill to her whole group. Under this configuration members can't share skills with a group, and no setting turns that on. Skills are also not covered under the organization's BAA.